# Design note: what a `spawn-runner` hook receives from the Claude Code orchestrator

Claude Code self-hosted environments (public beta on Team and Enterprise plans) scale on demand through `claude self-hosted-runner orchestrator`, which calls a `spawn-runner` hook to start runners. The hook lives in the directory given to `--hooks-dir`, a flag the orchestrator requires. Its other flags shared with the runner (`--api-url`, `--environment-secret-file`, `--health-port`, `--log-level`) keep the runner's defaults and any matching environment variables.

## Settings the hook must forward

| Orchestrator flag | Variable the hook receives |
| :- | :- |
| `--agent-proxy-url <url>` | `SELF_HOSTED_RUNNER_AGENT_PROXY_URL` |
| `--no-agent-proxy-session-tokens` | `SELF_HOSTED_RUNNER_NO_AGENT_PROXY_SESSION_TOKENS` |

The hook is responsible for setting these variables on each runner it starts. The first holds the URL of a self-hosted Agent Proxy. The flag wins over the same variable in the orchestrator's own environment, and an unusable URL ends the orchestrator at start. The second setting is off by default and has the runners register directly.

## Labels the hook can act on

`--hook-label <label>=<values>` exposes a session's `--metadata` label as `CLAUDE_RUNNER_META_<LABEL>`. Allowed values are written as a list or a range, and the flag is repeated once per label:

```bash
claude self-hosted-runner orchestrator \
  --hooks-dir /etc/runner/hooks \
  --min-idle 0 \
  --hook-label size=small,large \
  --hook-label cpus=1..64
```

A spawn request carrying a value outside the allowed set blocks that session from spawning. Fixed-fleet runners pay no attention to labels, so one of them can still take the session. Labels need `--min-idle 0`, Claude Code v2.1.328 or later, and the same definitions on all replicas.